**The example Schedule of Activities grid**

The example Schedule of Activities in the NIH/FDA clinical trial protocol template, part of the clinical-trial-protocol skill in Anthropic's healthcare GitHub repository, is a table with procedures as rows, visits as columns and X marks where a procedure occurs. It should be modified as appropriate. Rows include informed consent, demographics, medical history, randomization, administering the study intervention, concomitant medication review, physical exam, vital signs, performance status, hematology, serum chemistry, pregnancy test, EKG, adverse event review and evaluation, radiologic/imaging assessment, other assessments (e.g., immunology assays, pharmacokinetic) and completing Case Report Forms (CRFs).